Copying settings from a staging note seemed harmless until a developer at a wedding-planning platform compared them with the admin screen. The install that links Claude to the vendor directory had saved the identifier of a different tunnel. The first instinct was to throw everything away and start over.

MCP tunnels in Claude Enterprise have a narrower fix. When setup stored the wrong domain or the wrong ID, the stored value can be corrected, and the Wrong domain or ID procedure covers both cases. The developer follows it for the ID.

Starting over has costs that are worth weighing first. Archiving a tunnel is permanent. A replacement tunnel also comes with a new domain, which gives each connector a new URL, so an Owner has to add the new connectors and members have to connect again.